**We want to serve the public keys for our agent tokens from a different host than the issuer URL. How do I tell self-hosted Claude Managed Agents about that?**

Use `agent_identity.jwks_uri` (`CMA_AGENT_IDENTITY__JWKS_URI`). It is the address that the issuer's discovery document advertises for the key set. Left unset, it is `<issuer>/.well-known/jwks.json`, where `<issuer>` is your `agent_identity.issuer` URL. Your situation, a key set hosted away from the issuer URL, is the only one that calls for setting it.

Configuring the server is half of the job: pass the same value to `export-issuer` as well.

There's also ongoing upkeep. Whenever a key changes, refresh the key set at each URL that serves your keys. If copies exist at more than one address, all of them need the update.